Haloo Trademark Clearance is a listing in the Claude marketplace that connects Claude to Haloo for trademark clearance workflows. Its tagline is "Full trademark clearance search, direct in Claude." Clearance here means searching trademark registries for records that conflict with a given mark, and the listing lets a user carry out that work with Haloo directly in Claude.